**The session-derived team name in task hook input**

A value like `session-a1b2c3d4` can appear in the input of a Claude Code hook that runs when a task is created or completed. It is a team name that comes from the session, and it is not always sent. A script that relies on it faces a coming change, because the field is already marked deprecated and is due for removal in a future release. That field is `team_name`, on both the `TaskCreated` and `TaskCompleted` events.